**Claude Opus 5 launch platforms**

Claude Opus 5 (`claude-opus-5`) became available in five places on July 24, 2026, the day it launched:

- the Claude API
- Claude in Microsoft Foundry
- Claude Models on Google Cloud (Google managed)
- Claude Platform on AWS
- Claude in Amazon Bedrock

Two entries in that list involve Amazon's cloud, and they are separate offerings: Claude Platform on AWS and Claude in Amazon Bedrock each carried Claude Opus 5 from launch.